**Code review: plugin version and marketplace calls in the Anthropic Rust SDK**

The submitted Rust code was meant to fetch the content of an organization plugin version and validate a plugin marketplace archive. The params variables are built elsewhere.

```rust
let content = client.organization().plugins().versions().retrieve(retrieve_params).await;
let report = client.organization().plugin_marketplaces().update(update_params).await;
```

**Line 1.** `retrieve(VersionRetrieveParams)` sends `GET /v1/organizations/plugins/{plugin_id}/versions/{version}` and returns a `PluginVersion`. For the content, call `download(VersionDownloadParams)`, which sends `GET /v1/organizations/plugins/{plugin_id}/versions/{version}/content` and returns a `ByteStream`.

**Line 2.** `update(PluginMarketplaceUpdateParams)` posts to `/v1/organizations/plugin_marketplaces/{marketplace_id}` and returns `PluginMarketplace`. Validation has two dedicated methods. `validate_archive(PluginMarketplaceValidateArchiveParams)` sends `POST /v1/organizations/plugin_marketplaces/validate_archive`, and `validate_repository(PluginMarketplaceValidateRepositoryParams)` sends `POST /v1/organizations/plugin_marketplaces/validate_repository`. Either one returns `PluginMarketplaceValidationReport`.

Corrected:

```rust
let content = client.organization().plugins().versions().download(download_params).await;
let report = client.organization().plugin_marketplaces().validate_archive(archive_params).await;
```

**On the planned cleanup step.** The author proposed deleting old versions and unused marketplaces in a follow-up change. Neither resource has a delete method. Besides `retrieve` and `download`, `versions()` offers `create(VersionCreateParams)`, a `POST` to `/v1/organizations/plugins/{plugin_id}/versions` that returns `PluginVersion`, and `list(VersionListParams)`, a `GET` on that path that returns `Page<PluginVersion>`. It has no update method either.

For `plugin_marketplaces()`, the remaining methods are `retrieve(PluginMarketplaceRetrieveParams)`, a `GET` on `/v1/organizations/plugin_marketplaces/{marketplace_id}` returning `PluginMarketplace`, and `list(PluginMarketplaceListParams)`, a `GET` on `/v1/organizations/plugin_marketplaces` returning `Page<PluginMarketplace>`. A create method is also absent there.